**Text chunking in a RAG pipeline**

Text chunking is the step that breaks documents into smaller pieces, called chunks, in a RAG (Retrieval Augmented Generation) pipeline built with the Claude API. It is one of the most critical steps in building that pipeline, because the way documents are split directly affects the quality of the entire system. When the chunking strategy is poor, irrelevant context can be inserted into prompts, and the AI can give completely wrong answers as a result.